Five practices define the highest level of AI governance that Anthropic describes for agents. Policy checks run inside deployment pipelines, and violations of policy are detected automatically. Metrics track policy compliance and effectiveness, governance decisions leave audit trails, and lessons from incidents feed back into policy updates. Anthropic's guide "Zero Trust for AI agents" titles this capability continuous policy enforcement with automated compliance checking and places it at Advanced, above the Foundation and Enterprise tiers.